`toolRunner.streaming()` is the streaming mode of the tool runner, the Claude Java SDK component that executes tools on the application's behalf. It yields one `StreamResponse`, the SDK's handle for a stream of events, for each turn. Tool execution continues in this mode, so choosing to stream does not stop the runner from running the tools.

```java
toolRunner.streaming() // one StreamResponse per turn
```